**Q: Our firewall already allows Claude Desktop's base egress hosts. Isn't that enough for the local Microsoft 365 connector?**

It isn't, because the local connector in Claude Desktop on 3P calls Microsoft directly from each device. Beyond the base egress hosts, devices need outbound HTTPS access to:

- `login.microsoftonline.com` for Microsoft Entra sign-in
- `graph.microsoft.com` for Microsoft Graph data APIs
- your tenant's SharePoint and OneDrive hosts for file downloads
- `*.svc.ms` for PDF versions of Office documents, such as Word and PowerPoint files

GCC High and DoD deployments replace the first two hosts with `login.microsoftonline.us` and `graph.microsoft.us` (or `dod-graph.microsoft.us` for `us-gov-dod`), matching the connector's `azureCloud` setting.